Chatting with an AI saves time only as long as the person stays present, because the person has to direct each step. Handing over an entire workflow is the alternative. Scientists who practice it in AI Fluency for Scientists (beta) on Claude Academy come away with two products: an agent delivering weekly reports on their field, and a tested skill that performs part of their work as they would. The course titles this material "Learn to work agentically".